Twenty is the largest number of individual users that Claude lists at a time when it answers a usage question about specific people. Asking "Who are our least active users?", or asking for inactive seats or the top spenders, therefore yields at most 20 users per result. The limit belongs to analytics chat, the tab under Analytics that is available on Claude's Enterprise plan.